**Teaching Claude Platform to recognize your token signer**

Every service at an online chess platform already receives a signed identity token from the company's OIDC provider. A backend developer wants those tokens to count for Claude access and asks where to tell Anthropic about the provider.

The place is a federation issuer, part of Workload Identity Federation (WIF). An issuer has an ID starting `fdis_` and registers an OIDC identity provider with your organization. Its `jwks` field determines how Anthropic fetches the provider's signing keys. The field is a discriminated union: its `type` (`discovery`, `explicit_url` or `inline`) selects the variant and the fields that accompany it.

In Python, issuers are managed through the Admin API at `client.organization.federation.issuers`, with an `org:admin` OAuth token and never an Admin API key. After registering the issuer, create a federation rule that binds it to a service account, so matching tokens can act as that account.